**I signed up for Claude before the Fable 5.2 launch but I'm still in a free trial. Did I miss the resets?**

No, provided your subscription started before November 9, 2026 at 10:00 am PT and your plan is eligible. Fable limit resets, which restore usage spent on Fable models, go only to accounts with paid billing in place before that cutoff. A subscription that began before it and is still in a free trial receives its resets once it converts to paid. Self-serve Team trials already count as paid.

Team and Enterprise seats have two requirements: the organization's billing must have been in place before the cutoff, and the seat holder must have joined the organization before it.